**Legacy ZDR, standard retention, and the model-specific exception**

Legacy zero data retention (Legacy ZDR), where an organization has that arrangement, covers the model calls that a self-hosted Claude Managed Agents server makes to the Claude API. The coverage matches that of other Messages API calls. More generally, these calls are subject to the data retention agreement and settings that your organization has with Anthropic, and Anthropic's commercial data retention policy describes standard retention. One exception applies: certain models carry a data retention requirement of their own, in force wherever those models are offered.